**Q: In a Claude Managed Agents team, one of my subagents needs another's output first. Do I have to orchestrate that ordering in my own code?**

The coordinator's system prompt can lay out the hand-offs: name each subagent, say what to send it, say when to consult the advisor (a model it can ask for guidance), and give the output path, such as `/mnt/session/outputs/proposal.md`.

The Claude Cookbook's sales-proposal example (May 3, 2026, Managed Agents beta, `claude-opus-5` by default) includes these steps:

```
1. Send the prospect's industry and size to prospect_researcher.
2. Send the prospect's industry, size, and (once the researcher reports back) their priorities to case_study_picker.
3. Send the seat count and usage tier to pricing_modeler.
```

There the coordinator starts the researcher and pricing modeler in parallel. The case-study picker runs only after the researcher reports, because it needs those priorities to score relevance.